**Which Anthropic plugin handles commits, pull requests and stale branches?**

For developers who want one slash command in place of several git commands, Anthropic wrote a plugin that covers committing, opening pull requests and clearing out stale local branches. Those jobs map to `/commit`, `/commit-push-pr` and `/clean_gone` respectively. The version listed in its README is 1.0.1, with Anthropic (support@anthropic.com) named as author. It is called the Commit Commands Plugin, and its folder in the anthropics/claude-plugins-official repository is `plugins/commit-commands`.